Before trusting the JWT that names an agent in self-hosted Claude Managed Agents, an MCP server or gateway has to confirm the signature. It reads `kid` from the token's header, finds the published key with the matching ID, and verifies with it, using the `RS256` algorithm when the key is RSA. That key comes from the URL in `jwks_uri` when the server sets one, and otherwise from `<issuer>/.well-known/jwks.json` under the issuer URL.